**Q: I suspect that not every record shown in Zoom's CRM-Sample screens comes from the API. Am I imagining that?**

Your suspicion agrees with what the Zoom plugin for Claude reported. That partner-built plugin, found in the anthropics/knowledge-work-plugins GitHub repository, reviewed https://github.com/zoom/CRM-Sample in its phone skill reference, `crm-sample-validation.md`. The review found that some screens contained hardcoded demo records alongside live API calls. A hardcoded record is written into the app itself instead of being fetched, so the sample mixed both kinds of data. The finding applies to some screens only, and the review does not name which ones.